**I can critique the biology in Claude's suggestions, but not the parts outside my field. How do I push on those?**

Ask Claude to assess the work through another expert's eyes. AI Fluency for Scientists (beta) on Claude Academy suggests picking a field you don't know, and its example uses behavior change:

```
If you were a world-class expert in behavior change, focused on helping scientists change how they work by using AI, what recommendations would you give me that would help make these experiments more effective? Remember, my goal is to transform how I work to take advantage of the power of AI.
```

Send it in the same chat where you have been discussing the work. The decision about which recommendations to keep remains yours.